# Code review: a release script for the Plugins API

A teammate at a Claude Enterprise organization submitted this Bash script. It calls Update Plugin (`POST /v1/organizations/plugins/{plugin_id}`), which sets and pins the version of an organization-owned Plugin served to members.

```bash
for PLUGIN_ID in $ALL_PLUGIN_IDS; do
  curl https://api.anthropic.com/v1/organizations/plugins/$PLUGIN_ID \
      -H 'Content-Type: application/json' \
      -H "Authorization: Bearer $ANTHROPIC_API_KEY" \
      -d '{"served_version_id": "latest"}'
done
```

**Blocking: the body value.** `served_version_id` does not accept `latest`. Each Plugin needs a real version ID with the `pluginver_` prefix.

**Blocking: no version header.** The script sends neither `anthropic-beta: ce-plugins-2026-09-01` nor `anthropic-version`. Skipping the beta header is allowed, but a request without it must include `anthropic-version`. Add `-H 'anthropic-version: 2026-10-21'`.

**Check the key.** `ANTHROPIC_API_KEY` has to hold an Admin API key with the `write:plugins` scope.

**Pace the loop.** The limit is 60 requests per minute per organization, and all Plugins API requests that create, change, or delete something draw on it. Other write jobs running at the same time reduce what this loop can use.

**Handle scan timing.** If the organization has content scanning enabled, a version whose `content_scan.status` is `processing` is refused with HTTP 409 and `error_code` `scan_pending`. The script should retry once the scan finishes. It should also retry a 503, which is returned when the scan outcome cannot be read at that moment.

**Confirm the intent.** Every successful call pins a Plugin, and pinning cannot currently be undone, so the loop should cover only Plugins meant to be pinned.